Historical data goes into a three-statement template before forecast assumptions, and the formulas are verified for those historical periods before moving on. The sequence opens with locating the designated input cells, usually highlighted or labeled, and continues after the assumption drivers with a review of calculated outputs. Whenever a formula cell has to change, its original formula is recorded beforehand. Together these make up the five-step "Safe Data Entry Process" in the 3-statement-model skill that Anthropic publishes for Claude in anthropics/financial-services.